A sentence from a stranger's blog turns up, nearly word for word, in the instructions handed to the agent that updates a museum's exhibit database. The developer is surprised, since that agent has no web access.

The setup is the lead/fetcher/writer split on Claude Managed Agents (beta): a fetcher reads the web, a writer changes records, and a lead assigns tasks. The split does not fully block untrusted text. The fetcher returns short results in the format its system prompt requests, but it builds them from untrusted pages, and the lead can relay that text to the writer. For this reason the writer's tools should keep the `auto` or `always_ask` permission policy; with `always_ask`, a person approves each call.

Information can travel outward too. The fetcher can send some of what it reads to sites on its `web_fetch` list, and to the search provider inside its queries.